# Decision guide: handling eligibility list versions

This guide covers four situations that arise with the Claude API's beta Eligibility Lists endpoints, which serve versioned eligibility lists and their files. Only platforms that Anthropic has approved for this can call them.

**You hold a version and want to know whether a different one is now the newest.**
Send `limit=1` to `GET /v1/user_profiles/eligibility_lists`. Compare the `id` that comes back with the `id` you hold, and the result shows whether the newest version has changed.

**You receive HTTP 404 with `eligibility_list_file_retired`.**
The file for that version has been retired. List the versions again, then download the newest one. The error's details come as a `BetaEligibilityListFileRetiredErrorDetails` object.

**You receive HTTP 404 with `eligibility_list_not_found`.**
Among the eligibility list versions that your organization can read, none has the ID you supplied. The details object in this case is `BetaEligibilityListNotFoundErrorDetails`. Because the retired-file error is also a 404, branch on `error_code` and not on the status.

**You need to know what a version's length and hash refer to.**
Look at the `BetaEligibilityListFile` object. Its values describe the file itself, so they are not the measurements of a compressed transfer. The `sha256` string holds the SHA-256 of the file's bytes in 64 lowercase hexadecimal characters. The `size_bytes` field, an int32 number, counts the file's length in bytes.